On a fantasy football site, the settings page has an ordinary hyperlink that lets a logged-in manager start connecting a Claude account. A reviewer flags it before launch.

Adding Sign in with Claude (beta) to an existing account must begin from a `POST` form, not a plain link. The form needs these properties:

- It is covered by cross-site request forgery (CSRF) protection, with a token tied to the session.
- It shows the account's verified email address, so the manager sees which account is affected.
- Other sites can't show it in a frame.
- It carries the account's ID.

When the form arrives, the server continues only if that ID matches the account logged in to this browser's session. It then stores the session's account ID on the server together with `state`, `nonce`, and the code verifier. These measures guard against a browser tricked into the wrong account.